**URL structure of a tunneled MCP server**

The URL of a server behind an MCP tunnel on Claude Platform (research preview) has the host `<subdomain>.<your-tunnel-domain>`. Its path is determined by the upstream Model Context Protocol (MCP) server, because the proxy in your network forwards the path untouched. FastMCP's `streamable-http` transport serves at `/mcp`, as in `https://echo.YOUR_TUNNEL_DOMAIN_HERE/mcp`. Other servers might use `/` or a custom path, so check the server's documentation.